**Alternative investments inside Claude**

An advisor checking a client's alternative holdings for net asset value (NAV), commitments, unfunded capital, recent capital activity and performance can do so in Claude through iCapital's connector. Querying fund data, reviewing how managers and funds have performed, and viewing public and private holdings together are handled by the connector to CAIS's alternative investment platform. Anthropic lists both among the connectors of Claude for Financial Advisors.